**My batch script sleeps a hardcoded 10 seconds whenever Claude rate limits it. Is there a better number?**

Use the value from the response instead of guessing. When the Anthropic Python SDK raises `anthropic.RateLimitError`, the exception exposes the HTTP response as `e.response`, and its `retry-after` header holds the wait time in seconds:

```python
import time
import anthropic

try:
    response = client.messages.create(...)
except anthropic.RateLimitError as e:
    retry_after = int(e.response.headers.get("retry-after", "60"))
    time.sleep(retry_after)
```

The `"60"` is a fallback, so the script waits 60 seconds if the header is missing. Keep in mind that the SDK also retries 429 responses on its own with exponential backoff, twice by default, and `max_retries` changes that count.